**House style for generated decks and spreadsheets**

A company with a set look for its presentations, or a fixed layout for its spreadsheets, should put those specifics into the prompt. The model receiving them, Claude Opus 5, can build well-structured slide decks and can create or work with complex multisheet spreadsheets whose formulas are non-trivial. Any styles or templates it needs to follow are the part the developer supplies.